A hotel revenue tool checks its background rate-analysis jobs with a `time.sleep(30)` loop, so a job that finishes early sits unreported for half a minute.

In a Python loop for async tools on the Messages API, where slow calls get `status: "running"` first and a final `tool_result` later, `futures.wait` returns as soon as one job completes. Keep the futures in a dict keyed by `tool_use` id:

```python
from concurrent import futures

running: dict[str, futures.Future[str]] = {}

def take_finished(seconds):
    futures.wait(running.values(), timeout=seconds, return_when=futures.FIRST_COMPLETED)
    results = []
    for tool_use_id, future in list(running.items()):
        if future.done():
            del running[tool_use_id]
            error = future.exception()
            if error is None:
                results.append({"type": "tool_result", "tool_use_id": tool_use_id, "content": future.result()})
            else:
                results.append({"type": "tool_result", "tool_use_id": tool_use_id,
                                "content": f"{type(error).__name__}: {error}", "status": "failed"})
    return results
```

Every future that is `done()` is removed and turned into a final result, so several can be collected at once. Passing a timeout of 0 skips the waiting and picks up only the calls that have already finished.